**Q: Which plan do I need for Claude's app integrations, do they work on a phone, and where can I browse them?**

As of Anthropic's April 23, 2026 announcement, no particular plan was required: connectors, which link outside apps to Claude so it can access them on your behalf, were available on all plans. They worked on phones too, with the condition that mobile was in beta at that date. The full list of connectors is in the Claude directory at claude.ai/directory/connectors.